**Memo to finance: why some spend sits outside every project**

You asked why the project breakdown includes cost with no project attached. The breakdown comes from the Usage and Cost Analytics API, grouped by both project and project tag, which is a beta feature (header `analytics-usage-cost-2026-08-24`). A row with no project ID is expected, it has no tag value either, and it collects several kinds of usage.

*Research runs.* When someone runs Research in claude.ai, part of the run's cost goes to the rows with no project ID. The messages of the chat itself are still counted under the chat's project, so one piece of work can be split between the two.

*Work on personal computers.* Some Claude Code or Cowork usage on a person's own computer goes there too, when it's for a project that the person can't open. That project might have been deleted, might belong outside our organization, or might be someone else's private project.

*Work with no project to record.* This covers usage outside any project, even where the chat or session carries a tag, and usage from products that don't record a project.

*Timing.* Most usage that predates reporting by project for our organization has no project ID. So does some usage that had no project assigned at the moment it occurred, although its session has one.

Keep these rows in your sum when you check the breakdown. The figure to compare against comes from the same request with its group-by values removed. A gap in the last few decimal places is rounding.